Lucía is a graduate student writing her first Ruby script to have Claude comment on survey answers. She has put the `anthropic` gem in her project's Gemfile, the file that lists a project's packages. Now she faces an empty script and is unsure what belongs at the top before she can create a client.

The getting-started example of the Anthropic SDK for Ruby, the library for reaching the Claude API from Ruby, opens with two lines. It requires `bundler/setup` first and `anthropic` second:

```ruby
require "bundler/setup"
require "anthropic"

anthropic = Anthropic::Client.new(
  api_key: ENV["ANTHROPIC_API_KEY"]
)
```

Lucía copies the two `require` lines in that order. The second one loads the SDK, and the client is created with `Anthropic::Client.new` after it.